**Q: Our LLM gateway forwards to Amazon Bedrock, and the upstream rejects beta fields in Claude Code's requests. Can we stop those at the client?**

Yes. Set `CLAUDE_CODE_DISABLE_EXPERIMENTAL_BETAS`, which stops Claude Code from sending pre-release capability headers and body fields.

Add it to your rollout when the gateway forwards to an Amazon Bedrock or Google Cloud's Agent Platform upstream that rejects beta fields. It's a conditional variable, so other gateway setups don't need it by default. Distribute it the same way as the gateway address and credential: centrally through managed settings, or as a value that developers set on their own machines.